Kwame, a recruiter, finished describing his candidate outreach routine and answered all of Claude's questions. A card with a file appeared in the conversation, yet his list of plugins still shows nothing new.

One step remains in **Create with Claude**, the plugin builder in claude.ai and the Claude desktop app. Claude writes the plugin's skills and commands, includes the connectors Kwame chose, and assembles everything as a `.plugin` file, which it shows as a file card in the conversation. Kwame selects **Save plugin** on that card to add the plugin to his account. After that, it is listed on the your plugins page at claude.ai/customize/plugins/yours, where he can open it and read what it contains.